Anthropic's "Zero Trust for AI Agents" guide poses two questions that security teams should be able to answer. The first is "would we know within an hour if an agent went rogue?" The second is "Can the team take time off without worrying about undetected agent misbehavior?" Uncertain answers, the guide says, mean that the foundational controls need more work.